To learn what each configuration field means before deploying MCP Tunnels (private beta) on Kubernetes, an administrator can read the comments in the Helm chart's default values file. Getting a local copy of that file is step one of the deployment, ahead of configuring routes to MCP servers. The copy comes from running `helm show values` against the `mcp-tunnel` chart:

```shell
helm show values \
oci://us-docker.pkg.dev/anthropic-public-registry/charts/mcp-tunnel \
--version 0.1.0 > values.yaml
```